**Q: Does the USAFacts connector for Claude already include every kind of government dataset, or is coverage limited for now?**

Coverage is limited for now. In the Claude marketplace listing for its Government Data Connector, USAFacts writes: "We're starting with economic data and adding more government datasets over time." The topics that the listing names fit that starting point: unemployment, housing, inflation, federal spending and the national debt. Because USAFacts says datasets are being added over time, check what is offered before relying on the connector for a particular subject. You can learn more about the connector and see what data is currently available at https://usafacts.org/claude-connector/.